# Worked example: reading the balance on the Claude for government Billing page

An organization owner opens **Billing** in the Claude for government organization admin portal. Her organization uses self-managed seat tiers, whose usage draws from a funding pool called the billing account, and it is the only organization on that account. That combination lets her see the available balance. An organization with self-managed tiers that manages the account would see it too. In any other case, the page explains why no balance is shown.

Suppose the total beside the balance is $400,000.00, and the **Used and expired** line below reads:

> $20,000.00 used (5%) · $280,000.00 expired

**Step 1: identify the period.** Both figures count from the last time credit was added to the account.

**Step 2: check the sum.** Used, expired and the balance add up to the total. Subtracting $20,000.00 and $280,000.00 from $400,000.00 leaves an available balance of $100,000.00.

**Step 3: read the bar.** Its length represents only what was used, here $20,000.00. The $280,000.00 that expired unspent does not lengthen it, so a short bar is no proof that most of the total is still available. The bar's color follows the spend alerts.

**Step 4: interpret an alert.** If the balance runs low, the spend-alert banner and the alert email will tell her what percentage of credits is left, since her organization can see the balance. That percentage does not count credits that expired.

The next time Anthropic adds credit, the used and expired figures both return to zero.